**The `slack_workspace` level in `items.sources`**

`slack_workspace` appears under `items.sources.instructions`, `items.sources.model` and `items.sources.reply_mode` in `anthropic_beta_claude_tag_slack_channels`, a data source of the public beta Anthropic Terraform provider. Each of those objects tells which settings level a channel's value comes from. The workspace level carries exactly one attribute, the read-only string `slack_workspace_id`, which is the workspace's identifier and starts with `slws_`.

```text
items.sources.instructions.slack_workspace.slack_workspace_id
items.sources.model.slack_workspace.slack_workspace_id
items.sources.reply_mode.slack_workspace.slack_workspace_id
```